**Q: My Claude Agent SDK agent has several custom tools that only look data up, like fetching a temperature or a forecast. How can I let Claude run them at the same time?**

Mark them with the `readOnlyHint: true` annotation. Setting it on a custom tool lets Claude call that tool in parallel. The condition is that the tool has no side effects, which fits lookups like yours that read a value and change nothing. A tool that writes to a database or otherwise alters state does have side effects, so it is not a candidate for `readOnlyHint: true`.